**Create Federation Rule and List Federation Rules (Claude API)**

Create Federation Rule is the Claude API operation reached with `POST` on the federation rules path, and List Federation Rules is reached with `GET` on the same path. Both are Organization endpoints:

```
POST /v1/organizations/federation_rules
GET  /v1/organizations/federation_rules
```

Each one requires an OAuth access token carrying the `org:admin` scope, which comes from `ant auth login --scope org:admin` or a workload identity federation rule. They do not accept Admin API keys.